How much an individual person may spend in Claude for Government is governed by seat tiers. This is a per-person limit, which differs from the optional spend cap that a tenant administrator can give a whole organization in the **Seats and spend caps** step of the tenant setup wizard. An administrator who wants to change the limits that apply to people, and not the cap on the organization, should look at the seat tiers.